# Launch checklist for an async tools client

Work through this list before a Python prototype built on async tools moves into an application. Async tools are part of Claude Managed Agents, and they let a client run a custom tool (code on your side) in the background while it continues to message the agent.

**Environment**
- [ ] The latest version of the SDK is installed.
- [ ] `Anthropic()` can find a credential, for example a CLI sign-in.
- [ ] An agent environment exists.
- [ ] The team knows that Managed Agents is in beta, under the header `managed-agents-2026-04-01`, and that the Python calls sit under `client.beta`: `client.beta.agents.create`, `client.beta.sessions.events.send` and `client.beta.sessions.events.stream`.

**Results**
- [ ] Success and failure both end in a `user.custom_tool_result` event, since a call without a result remains open. The real tool code that replaces the stand-in stays inside the guard:

```python
try:
    text, is_error = run_deploy(tool_input), False
except Exception as error:
    text, is_error = f"Deploy failed: {error}", True
```

**Permissions**
- [ ] If the client launches a tool the moment `agent.custom_tool_use` arrives and ignores the call's permission outcome, every tool it launches is on `always_allow`. A custom tool created through the API gets that setting by default. Confirm that it still applies.

**Scope of the loop**
- [ ] A simple loop exits at the first `session.status_idle` event whose stop reason isn't `requires_action`. That design rests on three assumptions: a single tool call, no budget, and no other call waiting on the client. Each has been checked against the application.
- [ ] Failures have handling, including an event stream that ends early.